Why won't the new analytics repository go in? A developer at a language-tutoring app, whose Claude organization stores data outside the US, has written a script that should let Claude work on `acme/web` from the team's Slack channel:

```python
client = anthropic.Anthropic()

client.beta.organization.claude_tag.bundles.repositories.update(
    "capp_011CZkZjLP1cWxj5EtMmdgbq",
    repositories=["acme-labs/*", "acme/api", "acme/web"],
)
```

This Python SDK call has the right shape for the Claude Tag API, which is in beta for Claude Enterprise organizations only. The obstacle is the organization. Ones that store data outside the US are among the organizations with restricted changes, and those can't add repositories to a Claude Tag Bundle, the object that gives Claude GitHub access wherever it is attached in Slack.

Replacing an `owner/*` entry such as `acme-labs/*` with individual repository names also counts as adding, so this organization can't do that either.